**Q: Tasks and chats from Claude Desktop seem to be missing from our Claude Code metrics in Claude Console. What might cause that? We use Claude Desktop on 3P with the Claude API.**

Check the `env` variables in your Claude Code server-managed settings. In Claude Desktop 20.24353.0 or later, starting a task or chat in the Claude tab can make the app ask Anthropic for those settings. Once the app has them, new tasks and chats follow some variables in `env` that reduce Claude Code's telemetry to Anthropic.

`DISABLE_TELEMETRY` is one example. With it set to `1`, your Claude Code metrics in Claude Console leave out those tasks and chats. Permission rules and hooks from the same server-managed settings don't apply to tasks and chats.